A game studio runs two internal MCP servers, one for bug reports and one for build status, and wants Claude to reach both through a single connection. The developer drafts the YAML as a list of entries, each starting with a dash.

That shape is wrong for MCP tunnels on Claude Platform (research preview). In the Docker Compose install's proxy config, `config/mcp-proxy.yaml`, `routes` is a flat map. Each key is a subdomain of the tunnel domain, and each value is the URL of an upstream MCP server:

```yaml
routes:
  echo: http://hello-mcp:9000
  bugs: http://bug-tracker-mcp:9000
  builds: http://build-status-mcp:9000
```

The `echo` entry points at the sample MCP server used for testing. The studio can replace it with its own routes or add them beside it. The `bugs` and `builds` names and addresses are this studio's own, and those servers must be running and reachable from the host.